An airline crew-rostering agent on Claude Opus 5.5 decides during its reasoning that certain pairings will not work, but its replies list only the final roster. Since the team added its own recap prompt, the agent proposes the rejected pairings again after long sessions.

The recap prompt is the `instructions` parameter of threshold compaction, the Claude Messages API beta (`compact-2026-01-12`) that summarizes older context. With custom `instructions`, these models summarize from the visible conversation alone, so details found only in earlier thinking blocks never reach the summary:

- Claude Fable 5.2 and Fable 5.1
- Claude Mythos 5.2 and Mythos 5.1
- Claude Opus 5.6 and Opus 5.5
- Claude Sonnet 5.6 and Sonnet 5.5
- Claude Haiku 5.5

When the summary needs those details, the fix is to remove `instructions` and keep the default prompt:

```python
context_management={"edits": [{"type": "compact_20260112"}]},
```